Whenever a florist's wholesale customer needs a one-time bulk quote, the developer edits the shop assistant to add a pricing tool, starts the conversation, then edits it back. Each round trip leaves two more entries in the assistant's history.

In Claude Managed Agents, every update that changes an agent creates a new version, so updates suit lasting changes. For one-session changes, session creation has a better option. The `agent` parameter takes three forms: a string ID, which uses the latest version; a `{"type": "agent"}` object, which can pin a version; and `agent_with_overrides`, which replaces parts of the configuration for a single session.

The third form fits the bulk quote. The developer passes `"type": "agent_with_overrides"`, the agent's `id` and a `tools` list, and the agent is neither modified nor versioned. A different `model` could be tried the same way. The `tools` list replaces the agent's list, so it must name every tool the session needs.